# Questions about the replies a client sends in a Managed Agents async tools session

These answers apply to Python clients of Claude Managed Agents sessions created with `async_tools={"type": "enabled"}`. In such a session the agent keeps working while tool calls wait, and the client answers each call when its event arrives. Below, `call` is a tool-use event read from the session stream.

**What do I send for a call that needs approval?**
A tool-use event whose `evaluated_permission` is `ask` gets a `user.tool_confirmation` whose `result` is `"allow"` or `"deny"`. Send `"deny"` if your approval code raises an exception, and write that code to deny when nobody is attending.

```python
send({"type": "user.tool_confirmation", "tool_use_id": call.id, "result": result})
```

**How does a custom tool's output go back?**
A custom tool is one that your own code runs. Its output travels in a `user.custom_tool_result`:

```python
send({
    "type": "user.custom_tool_result",
    "custom_tool_use_id": call.id,
    "content": [{"type": "text", "text": text}],
    "is_error": is_error,
})
```

Replace empty output with `"(no output)"`. After an exception, send text such as `f"{call.name} failed: {error}"` with `is_error` set to `True`. The agent reads that text.

**Why does `send` retry so often?**
A call waits until it has an answer, so both kinds of reply go out with extra retries:

```python
def send(reply) -> None:
    client.with_options(max_retries=100).beta.sessions.events.send(session.id, events=[reply])
```

**How can I tell that a call already has a result?**
Keep a `closed` set of call IDs, filled from result events. The ID field depends on the event type:

| Event | ID field |
|---|---|
| `user.custom_tool_result` | `custom_tool_use_id` |
| `agent.tool_result`, `user.tool_result` | `tool_use_id` |
| `agent.mcp_tool_result` | `mcp_tool_use_id` |

Skip any call whose ID is in the set. A custom tool should look again just before a step that can't be undone.